Priya maintains a weather-data MCP (Model Context Protocol) server and wants other people to find it. Her team lead asks whether the public listing she plans to automate is settled enough to set up once and forget.

She is publishing to the MCP Registry, and the accurate answer is that the MCP Registry is currently in preview. Until it reaches general availability, breaking changes may occur, and data resets may occur too. A GitHub Actions workflow that publishes her server today could therefore need changes later, and data in the registry could be reset.

Priya tells her lead that the automation should be treated as something to revisit. If she hits a problem with the registry, the place to report it is the GitHub issue tracker at https://github.com/modelcontextprotocol/registry/issues.